**The log text `the server answered 535` and the two values to fix**

`the server answered 535` reports the mail server's reply to a self-hosted Claude Managed Agents server. It can be read in the server log or in the output of the `check-mail` command. Two values are candidates for correction: the `mail.username` setting, and the password, which comes from the `CMA_MAIL__PASSWORD` environment variable. Fix whichever one is wrong and restart the server afterward.